**Self-check: true or false on project cost reports**

Each statement concerns a Usage and Cost Analytics API report grouped by both project and project tag (beta, header `analytics-usage-cost-2026-08-24`).

**1. The full cost of a claude.ai Research run is listed under the chat's project.**
False. The chat's own messages count under its project, but part of each run's cost appears in rows that have no project ID.

**2. Claude Code usage for a deleted project can appear with no project ID.**
True. Some usage from Claude Code or Cowork on a person's own computer is reported that way when the person can't open the project. Deletion is one reason. A project outside the organization and another person's private project are two more.

**3. When rows miss the total by more than rounding, the first check is pagination.**
False. Start by confirming that rows with no project or no tag value, such as those in statements 1 and 2, were added. Next compare the `data_refreshed_at` timestamps of the report and the total, then confirm that every page was read.

**4. Different timestamps on the report and the total mean both requests should be resent.**
True. The data was refreshed between the two calls. The timestamp sits beside `data` in each response. Java and PHP name it `dataRefreshedAt`, and C# and Go name it `DataRefreshedAt`.

**5. Identical timestamps on pages one through five prove that the data held still.**
False. Later pages repeat the first page's timestamp, so a change between pages goes unseen. If every page was read and the gap remains, send both requests again.